**I just installed Anthropic's Engineering plugin and I'm still finding my way around. Am I right that telling Claude "production is down" is meant to bring up the incident skill?**

That's right. The description of the incident-response skill in Anthropic's Engineering plugin lists "production is down" as a trigger, along with "we have an incident". It names three other situations as well: an alert that needs a severity assessment, a status update in the middle of an incident, and writing a blameless postmortem after resolution. The skill can also be invoked as a slash command. Its argument is an incident description or an alert, as the argument hint `<incident description or alert>` indicates:

```
/incident-response $ARGUMENTS
```